**Identifying an MCP tunnel in a Terraform configuration**

Looking up an Anthropic MCP tunnel in Terraform takes one piece of information: the tunnel's ID, which has the form `tnl_...`. No other argument is required. That ID is passed as the String argument `tunnel_id` to `anthropic_beta_tunnel`, the tunnel data source of the Anthropic Terraform provider (`anthropics/anthropic`), and it can be read back from the read-only `id` attribute.

```hcl
data "anthropic_beta_tunnel" "private" {
  tunnel_id = "tnl_..."
}

output "tunnel" {
  value = data.anthropic_beta_tunnel.private.id
}
```